A graduate student wants a weekly roundup of news in his research area. He wonders whether he has to resend his request each time, and where the answer will turn up when it is done.

With a scheduled task in Claude Cowork, offered on all paid plans, there is nothing to resend. At creation, Claude saves his prompt as the task's instructions and then runs those instructions at the cadence he chooses. Because the prompt becomes the standing instructions, it should say fully what the roundup needs to cover.

Each scheduled task runs as its own Cowork session. When the results are ready, he reviews them just as he would for any other Cowork task. Clicking "Scheduled" in the left sidebar shows both upcoming and past runs.